**Bill through the old profile, or switch to the new one?**

When a customer's Claude organization turns out to be linked already through another of their profiles, the Claude Platform OAuth linked billing beta leaves two options. The developer can bill via the profile marked **Linked** on the User profiles page. Alternatively, unlinking it lets the customer repeat the approval with the profile that was refused. The customer has to confirm that the organization is theirs, since Anthropic keeps a profile's linked organization out of view. This choice follows `user_profile_already_linked` with a description beginning `This organization already has an active connection`.